**Billing a user profile without naming it**

A request that asks the Claude API to charge a linked customer has to say which customer. In Claude Platform linked billing (beta), a request with `bill_to: "user_profile"` carries the customer's user profile ID in the `anthropic-user-profile-id` header. Requests that authenticate with the customer's own access token can go without it. For other requests, setting `bill_to: "user_profile"` and omitting the header produces a 400 response with the code `user_profile_required`, and adding the ID to the header resolves it.